A preview of a risky command is only useful when it describes the folder where the command will run. A command line can move elsewhere first by means of `cd dir &&`, `pushd`/`popd` or `git -C dir`, and a `cd` within `( ... )` has effect only inside the parentheses, as in the shell. Claude Code's Blast Radius mod accounts for these cases, measuring in the folder that the line has moved to.